# Briefing: What the Zoom Plugin's Windows Rendering Example Sets Up

**Subject.** The Video SDK skill of the Zoom plugin (`partner-built/zoom-plugin` in the `anthropics/knowledge-work-plugins` repository) contains C++ code for displaying video on Windows with the Canvas API, in which the SDK renders straight into an application window.

**Ownership.** A class named `MyDelegate` inherits from `IZoomVideoSDKDelegate` and holds a pointer to a `VideoCanvasManager`, the helper that creates video windows and manages subscriptions. The manager is allocated in the delegate's constructor, which passes along the parent `HWND` and the `IZoomVideoSDK*`, and it is deleted in the delegate's destructor.

```cpp
class MyDelegate : public IZoomVideoSDKDelegate {
private:
    VideoCanvasManager* m_videoManager;
    
public:
    MyDelegate(HWND parentWindow, IZoomVideoSDK* sdk) {
        m_videoManager = new VideoCanvasManager(parentWindow, sdk);
    }
    
    ~MyDelegate() {
        delete m_videoManager;
    }
    
    void onSessionJoin() override {
        m_videoManager->SubscribeToSelf();
    }
    
    void onSessionLeave() override {
        m_videoManager->UnsubscribeAll();
    }
    
    // ... other callbacks
};
```

**Lifecycle rule.** The example's summary has three parts. Self video is subscribed in `onSessionJoin`. Remote users are subscribed in `onUserVideoStatusChanged`, on the condition that `status.isOn == true`. Unsubscribing happens in `onUserLeave`.

**Cleanup.** Teardown works at two scales. In `onUserLeave`, the delegate calls `UnsubscribeFromUser` for each user in the list it receives. In `onSessionLeave`, it calls `UnsubscribeAll()`, which removes every video subscription at once.

**Recommended rendering settings.** For aspect ratio the example favors `ZoomVideoSDKVideoAspect_PanAndScan`, a smart crop described as balanced. For resolution it favors `ZoomVideoSDKResolution_Auto`, under which the SDK makes the choice.